**Q: We're building a tutoring app on the Claude API where lessons run for dozens of exchanges. Is writing our own history-summarizing logic sensible, or is that only for agents?**

It fits your case. Manual chat-loop compaction means your code tracks tokens, requests a summary past a threshold, and replaces the message list with it. The Claude Cookbook (November 2025) recommends the pattern for learning conversations that span dozens of exchanges, extended brainstorming sessions, iterative refinement of drafts, designs or solutions, and any multi-turn chat interface.

You get full control over when and how compaction happens. That matters where the Anthropic Python SDK's automatic compaction isn't available, because `compaction_control` works with `tool_runner` for workflows with tools. If you use Opus 4.6, the same guide recommends server-side compaction, which needs no SDK-level configuration.